**Q: As a bookkeeper I wonder about this: when a Small Business plugin skill can't work out a number, what is it supposed to tell the owner?**

It should say that the figure cannot be determined, and stop there. The "Absent is not zero" file in Anthropic's Small Business plugin holds that the owner does not need the mechanism behind a data problem but does need to know which numbers to trust. It puts the principle this way: "A named gap is useful. A fabricated zero is worse than silence." The file's reasoning is that the owner acts on the number, and that these outputs get forwarded to banks, boards and accountants.